For Workforce Identity sign-in to Vertex, Claude Desktop on 3P first sends users to the organization's OpenID Connect provider and then trades the resulting ID token at GCP STS. The app needs the OAuth client ID of its desktop registration at that provider (public client, PKCE), given as `clientId`, the sole attribute marked required. It belongs in the object key `inferenceVertexWorkforceOidc`, supported since 1.10628.0, whose bootstrap-delivered values may await user approval.